At an architecture firm, the desktop support lead usually pushes app settings to each user's own part of the Windows registry. She plans to do the same with the Claude Desktop settings that restrict which Claude Console organizations staff can sign in to.

For this profile, user policy is the wrong target. The restriction comes from two keys in one managed profile: `forceLoginOrgUUID`, which lists the allowed organization IDs, and `enforceConsoleSignInOrgList` set to `true`, which makes Claude Desktop 5.11492.0 or later refuse the rest. A user who can write user policy (`HKCU`) can lift a limit that is delivered there.

She delivers the whole profile as machine policy (`HKLM`) on the Windows PCs instead. For the partners' Macs, she delivers it as a machine profile. The two keys stay together, because the app reads `enforceConsoleSignInOrgList` from that profile alone.